**I read that Opus 5.6 doesn't get fast mode in Claude Code. We run through Google Cloud's Agent Platform, so are we out of luck?**

No. That limit applies to the Anthropic API, where fast mode isn't generally available for Opus 5.6. On Google Cloud's Agent Platform, fast mode (faster responses at a higher per-token cost) can be turned on for two models, each with its own minimum Claude Code version:

- **Opus 5.6:** Claude Code v2.1.354 or later
- **Fable 5.2:** Claude Code v2.1.322 or later

One exception matters if you use the desktop app. In the Code tab of Claude Desktop, Opus 5.6 runs at standard speed on Agent Platform. Either model must also run in the global region or in the US or EU multi-region for fast mode to work.